**Status-check error messages on an MCP task**

`status requests come back with errors; retrying…` and `the server rejected this task's id; asking again…` are messages Claude Code shows on an MCP task, a long job running on a Model Context Protocol server. Neither needs action from you: wait while Claude Code retries. A third message, `status requests to server '<name>' came back with errors, and none succeeded in 300s`, does ask something of you, which is to check the server's health or its logs.